# A conversation about the `tools` array

*Two engineers are looking at a Messages API request that mixes several client tools.*

**Priya:** Our own tools each have a schema we wrote. The bash entry has no schema from us. Is something missing?

**Marco:** Nothing is missing. Bash is an Anthropic-schema client tool, and so is the text editor. You declare those with a date-versioned `type`, and each one accepts its own set of fields.

**Priya:** The browser entry looks stranger. It has no `name` at all.

**Marco:** That is correct for browser use and for computer use. Both are client toolsets: one entry without a `name` declares a fixed set of member tools.

**Priya:** Then where do the optional properties go?

**Marco:** `cache_control` and `allowed_callers` sit on the toolset entry itself. `defer_loading` works differently, because it is set for each member.

**Priya:** Suppose we rebuild this on Managed Agents. Do our custom tools carry over unchanged?

**Marco:** The usage changes. Today we define them in the request's top-level `tools` and send results back as `tool_result` blocks. On Managed Agents we would declare each on the agent with `type` `"custom"`, and our code would watch for `agent.custom_tool_use` events, which is how the calls arrive.

**Priya:** And if the company moves us off the Claude API to a cloud platform?

**Marco:** Defining tools is stable there too: on Amazon Bedrock, including bedrock-runtime, on Claude Platform on AWS, on Microsoft Foundry, and on Claude Models on Google Cloud, whether Anthropic managed or Google managed.